**Q: I set up the litigation-legal plugin a while ago and just want to tweak one setting. Do I have to redo the whole setup interview?**

No. The litigation-legal plugin in Anthropic's claude-for-legal GitHub repository includes the `/litigation-legal:customize` skill, which provides guided customization of your litigation practice profile. It lets you change one thing without re-running the whole cold-start interview (the plugin's initial setup) and without hand-editing YAML. The skill is meant for requests such as "change my [thing]", "update my profile", "edit my config" or "customize". As its argument it takes either a section name or a description of what you want to change, for example:

```
/litigation-legal:customize house style
```